**Q: I was told Claude Code won't run on Windows at all unless Git for Windows is installed. True?**

That overstates it. On native Windows, Git for Windows is recommended rather than required. Having it installed lets Claude Code use the Bash tool as its shell tool for running commands. When Git for Windows is missing, Claude Code uses PowerShell as the shell tool instead, so what changes is the shell that it works through.

Install Git for Windows from https://git-scm.com/downloads/win if you want Claude Code to have the Bash tool on native Windows. The recommendation doesn't apply to WSL: setups that run Claude Code under WSL do not need Git for Windows.